# The life of one Claude API user profile, stage by stage

Follow a single developer, Dana, who buys Claude API access through a reseller's gateway. Dana is the reseller's end customer, meaning a customer who uses Claude through another company's product or platform. A user profile is what lets Anthropic tell Dana's traffic apart from the rest of the reseller's traffic.

**Creation.** The reseller creates a user profile for Dana, as it does for each of its end customers. Anthropic gives the new profile an ID. That ID is opaque, and none of the details that the reseller provided about Dana are contained in it.

**Daily use.** Each time the reseller calls the Claude API for Dana, the request includes the ID of Dana's profile. The rule covers every request made for Dana.

**Verification.** Once profiles exist and IDs are being sent, the reseller performs the second setup step and checks that its end customers' requests, Dana's among them, carry a user profile ID.

**Upkeep.** Setup isn't the last time the reseller touches the profile. If Dana's details change, the reseller has a profile to manage. The same is true if Anthropic restricts or bans the profile.

**A program request.** Later, Dana wants to use an Anthropic program, the Cyber Verification Program, through the reseller's platform. The reseller responds by sending Dana a link to the Verification Portal, which is the route for an end customer who wants to use an Anthropic program through a platform.